Someone browsing the Claude marketplace for a way to make slide decks, ads, animated graphics, or social content will find a plugin that summarizes itself in one line: "Fully editable PowerPoints, Meta ads, motion graphics & social." That tagline belongs to the plugin whose full listed name is "Moda - Slides and Designs," and its address is claude.com/marketplace/plugins/moda.